A `compaction` block, in the Claude API beta Messages API (`POST /v1/messages`), is a summary that stands in for the messages it summarizes. Its `content` holds the summary text or null, and `encrypted_content` is a string or null. Two further fields are optional: `signature` and `tool_changes`.

```json
{
  "type": "compaction",
  "content": "The user asked for a trip plan and chose the second option.",
  "encrypted_content": null
}
```